# Domain entries in Claude Tag bundles

A bundle in Claude Tag groups the access that Claude gets in the Slack channels and workspaces where it is attached. One kind of item in a bundle is the domain entry, which does one of two jobs: it lets Claude reach a service that needs no credential, or it blocks requests to a host. The Claude Tag API (beta, Claude Enterprise plan) adds one with `POST /v1/organizations/claude_tag/bundles/{bundle_id}/domains`.

The body has two parts. `match` describes the requests that the entry covers, and `action` says what happens to them:

```json
{
  "match": {"hosts": ["status.example.com"]},
  "action": {"type": "allow"}
}
```

Setting `action.type` to `block` turns the same body into a block entry.

Four fields in `match` narrow or widen an entry. `hosts` is required for both actions and takes names such as `example.com`, or `*.example.com` for its subdomains. `methods` lists HTTP methods, `ports` lists port numbers, and `path_patterns` lists regular expressions for the path, such as `^/docs/`.

The defaults differ by action. An allow entry starts narrow: `GET`, `HEAD` and `OPTIONS` on port `443`, for every path. A block entry starts wide, covering every method, every port and every path. The body above therefore permits those three methods to `status.example.com` on port `443`, and its block version would apply to all methods and ports for that host.

Each action has a limit to keep in mind. Claude's fetch tool and plain HTTP requests follow the environment's network access, so a block entry doesn't cover them. An allow entry for a host that the channel's environment already allows restricts Claude to the entry's methods and paths.